A tester on a film-festival scheduling agent files a bug: the team switched off raw search content, yet some responses still contain complete search results. The tool definition reads:

```json
{"type": "web_search_20260318", "name": "web_search", "response_inclusion": "excluded"}
```

Claude's web search tool is behaving as designed. The `response_inclusion` parameter, available on `web_search_20260318` and later, removes only result blocks that a completed code execution call in the same response consumed. Code execution is where dynamic filtering runs Claude's code to trim results.

Two kinds of result always arrive in full, even with `"excluded"`: those from searches Claude called directly, and those from code execution calls that paused before completing. The Messages API returns them so that the application can send them back in the next request. The scheduling agent should keep these blocks for its follow-up request, and the tester can close the bug.